Claude Code, Level 2 is a workshop for which Anthropic lists four things attendees leave with. The first is their own project specced, with its first piece built, tested and in a reviewed pull request. The second is a REVIEW.md and automated code review on every pull request. The third is a scheduled run that has work waiting each morning. The fourth is their next project to hand off and one measure to track for 30 days.